A team choosing where to run a long coding agent wants a Fable model and an advisory token total for the loop. Foundry hosted on Azure does not fit, because its support for that feature includes no Fable model. Five other options do fit: Microsoft Foundry (hosted on Anthropic), either Claude Models on Google Cloud offering, Claude Platform on AWS, or the Claude API. On those, the Messages API beta called task budgets works with Claude Fable 5, Claude Fable 5.1 and Claude Fable 5.2.